Getting, saving and deleting what is on a Zoom whiteboard are three distinct operations that Claude can perform, each with its own tool. Content is retrieved with `whiteboard_content_get`, stored with `whiteboard_content_save` and removed with `whiteboard_content_delete`. The three content tools come with Zoom Whiteboard for Claude, the Claude marketplace plugin for creating and managing AI-powered whiteboards in Zoom.